**Prompt caching in the Claude API**

Applications built on the Claude API often send the same material with every request. A coding assistant may open each call with a system prompt of 6K tokens, and a tool-using application may attach detailed definitions for several tools each time. Message content can repeat across requests as well. Prompt caching is the optimization feature for these cases: it makes requests faster and cheaper when the same content goes to Claude again and again.

The mechanism has two phases. The first request with caching enabled writes its content to a cache. Follow-up requests read from that cache, so the same content is not processed a second time. The benefit depends on repetition, and caching helps only when the repeated content is identical. In many applications, identical content is sent extremely frequently.

Cached content has a limited lifetime. The default is 5 minutes, and every use of the cached content refreshes that window at no extra cost. An application that keeps reusing the content within each 5-minute window therefore keeps the cache alive. Developers who need a longer window can opt into a 1-hour cache duration, which carries an additional cost.

These lifetimes define what the feature is for. Prompt caching suits relatively frequent API usage and is not long-term storage. It is most effective when tool schemas stay consistent from one request to the next, when the system prompt is stable, and when the application makes multiple requests with similar context.